**Internal hostnames cannot be allowed or blocked**

Trying to block an internal name fails just as trying to allow one does. A developer who adds `printer.local` or `build.localdomain` to an agent's web tool configuration gets a rejected request from Claude Managed Agents, whose beta header is `managed-agents-2026-04-01`. Names ending in `.invalid`, `.internal` or `.localhost` meet the same result, as does plain `localhost`. The ban covers the `web_search` and `web_fetch` entries and applies to `blocked_domains` exactly as it does to `allowed_domains`.